**Q: My family never talked much about what my grandfather did in the Nazi years, and I've started digging. A cousin says the "NSDAP Archiv - DER SPIEGEL" plugin for Claude is pitched at people like me. Is she right?**

She is. The plugin's listing in the Claude marketplace says that DER SPIEGEL has made the membership records of the Nazi Party (NSDAP) searchable, and it speaks to people researching their own families. It asks: "Was your grandfather a member of the Nazi Party, the SS, or the Waffen-SS?" Two further questions follow in the listing: what such a membership tells you, and how you can dig deeper into your family's history.